**Q: Before I click "Edit with Claude" on our plugin, I'd like to know what I'm in for. Is it a long form to fill out? What does Claude do with it?**

It's a conversation, not a fixed form. In a plugin customize session, Claude first looks through your connected tools, such as Slack, email, and Drive, for signs of which systems your team uses. It then asks questions to confirm what it found and fill in what it couldn't. Those questions depend on the plugin and on what's already in your workspace, so answer what's asked and add anything else Claude should know about how your team works.

Once you've answered, Claude rewrites the plugin's skills to reference your tools, adds the matching connectors, and packages the result for you to save.